**Last rotation's brief in the Claude Cowork working folder**

The previous rotation's handoff brief belongs in the working folder that Claude Cowork uses to write a new on-call handoff. It gives Cowork context about the prior shift. Anything marked "monitoring" last rotation then carries forward into the new brief instead of getting dropped. For example, a folder named `Platform / Oncall / 2026-W17` would include the week 16 brief alongside the handoff template and runbook index.